A city manager in California wonders whether her city can get an AI assistant through a deal the state has already arranged instead of setting up its own. For Anthropic's Claude, such a route exists.

California state entities and local governments, including cities and counties, can buy Claude through the Statewide IT Shared Services (SITeS) program of the California Department of Technology (CDT). The agreement is STP-GENAI-26-ANTHROPIC, and purchases under it carry the applicable discounts. CDT administers the contract and owns eligibility determinations, so whether a particular body qualifies is CDT's decision and not Anthropic's. Ordering starts with a Contact Sales form to Anthropic's public sector team, continues with Std. Form 20A, and ends with submitting that form to CDT.